**Q: A coworker told me every Claude Fable model has data through June 2026. Does that include Fable 5?**

Your coworker is right about two of them but wrong about Fable 5. The training data for Claude Fable 5 extends up until January 2026. The June 2026 date belongs to Claude Fable 5.1 and Claude Fable 5.2. Each Claude model has its own knowledge cutoff, the date its training data reaches, and Claude Fable 5's sits five months earlier than that of those two versions. Claude Fable 5 may therefore not know about events or information from after January 2026, and it may not answer accurately when asked about them.